`tool_uses()`, `parse_input()` and `result()` are the helpers for answering tool calls in the Anthropic Rust SDK, which is in beta. `reply.tool_uses()` iterates over the tool calls in a reply. On each call, `call.parse_input()?` yields the input as the Rust type, here a `GetWeather` struct with a `city` field, and `call.result(...)` builds the result belonging to that call.

```rust
let results = reply
    .tool_uses()
    .map(|call| {
        let GetWeather { city } = call.parse_input()?;
        Ok(call.result(format!("It's sunny in {city}")))
    })
    .collect::<anthropic::Result<Vec<_>>>()?;
```